**When someone pastes my MCP server's URL into Claude as a custom connector, how does Claude tell my auth server who it is?**

Claude has three ways to identify itself to your authorization server once a customer adds your remote MCP server by URL as a custom connector. It can present the Client ID Metadata Document (CIMD) that Anthropic hosts for it. It can go through Dynamic Client Registration (DCR), the RFC 7591 mechanism for registering an OAuth client on the fly. Or it can use an OAuth client ID that the customer registered with you beforehand and typed into the dialog while adding the connector. Only that last route asks the customer to arrange anything with you ahead of time.